**Q: All the law firms in the regulatory-legal plugin's catalog have RSS feeds I can plug in, right?**

No. Of the four firms in the reg-feed-watcher source catalog (Anthropic's claude-for-legal repository, URLs verified as of May 2026), two have usable feeds. Hogan Lovells offers per-practice RSS sub-feeds at `https://www.hoganlovells.com/en/rss`. Covington & Burling publishes topic blogs, namely InsidePrivacy, Global Policy Watch, Inside Global Tech and Inside Tech Media, each a WordPress-style site with a standard `/feed` endpoint that should be verified per blog. For WilmerHale and Wilson Sonsini, no consolidated public RSS was located, and email subscription is the primary channel for their client alerts. The catalog treats all four firms as secondary sources, so their alerts are leads rather than authority.